**Is the tool safe to repeat? A check before reusing sample code**

Whether a tool can harmlessly run twice decides how much a developer must add to a sample client for Claude Managed Agents async tools. A tool that is safe to repeat can use the sample unchanged. One that is not, such as a tool that sends an email, needs a durable record of started calls and their results, which the sample lacks. The code in question, available in Python and TypeScript, is titled "Reference: Custom Tool Loop".